### "I changed the params, and the tool ran anyway"

Bug report, more or less: "Using Anthropic's Go SDK with the beta tool runner. When Claude requests a risky tool, I modify `runner.Params` expecting that to cancel it. It doesn't. Is the SDK broken?"

It's working as designed. A change to `runner.Params` only affects later requests to the Claude API. The tool calls Claude has already made still get run, because `BetaToolRunner` always runs the tools and appends the assistant message and tool results.

To stop a specific call, move the decision into that tool's handler and make it before the work starts. Returning an error there sends Claude a `tool_result` with `is_error: true`, and the work never runs. Write that check to be safe under parallel calls, since handlers for one turn run concurrently.